**Keeping computer use off on a specific computer**

To switch off computer use in Claude Desktop on one machine, whichever account is signed in, a Team or Enterprise administrator sets the Boolean policy `computerUseEnabled` to false. The key has no default value, needs version 5.1231.0 or later, and can't enable the feature, since a value of true doesn't turn it on. Windows expects a DWORD of 0 in the machine-wide key:

```powershell
Set-ItemProperty -Path "HKLM:\SOFTWARE\Policies\Claude" -Name "computerUseEnabled" -Value 0 -Type DWord
```